Once the user picks a commit option in `/claude-api build-eval`, the claude-api skill's workflow for building an eval of a Claude app, the choice is carried out in full. The eval's files are staged, the `.gitignore` lines are written, and the commit is made. Its message has two required elements: the name of the flow, which is the `<flow>` in `.claude/hillclimb/<flow>/`, and the baseline score from the full run.